In `mail.host`, a self-hosted Claude Managed Agents server expects only the SMTP server's hostname or IP address, with no port attached. The port has a setting of its own, `mail.port`, whose default is `587`. A settings file that states both values writes them on separate lines:

```yaml
mail:
  host: smtp.example.com
  port: 587
  from: cma-server@example.com
  recipients:
    - alerts@example.com
```

The `from` and `recipients` lines appear here because they are required along with `host`.